**Self-test: zero data retention for end customers on Amazon Bedrock**

These questions assume an AWS account that has zero data retention (ZDR) for a company's eligible end customers and doesn't serve Claude Fable, a model that the retention mode `none` can block. The mode `none` makes Amazon Bedrock block any model that would store requests or responses. Try each question before reading its answer.

**1. You set the `bedrock-mantle` account-wide mode to `none`. One project was given its own mode earlier. Which mode governs that project?**
The project's own mode governs, because it overrides the account setting. The project has to be changed individually, as does any other project with a mode of its own.

**2. The `bedrock-mantle` model check covers three models. Two list `none` in `allowed_modes` and the third doesn't. Do you switch the account to `none`?**
No. The mode remains what it is, and you take the case to your Anthropic account team.

**3. The same check can't find one of your models at all. Is that model ruled out?**
It isn't. Amazon Bedrock might offer it only on `bedrock-runtime`, an endpoint that has no such check. Its status is settled by a test request.

**4. When do you send that test request, and what counts as a pass?**
Send it after the mode is `none`. If Amazon Bedrock answers, the account can use the model with ZDR.

**5. An eligible end customer's requests have ZDR. Does their user profile, the record your company created for them, have it too?**
It doesn't. User profiles themselves sit outside what ZDR covers.